Claude Science skills compound across groups, Anthropic's adoption roadmap says, because so much computational biology shares structure: a single-cell skill built in oncology is most of the way to one built in immunology. At scale, the roadmap expects new hires to start on day one with the lab's encoded pipelines, skills to be shared across therapeutic areas, and "can someone help me run this" requests to the bioinformatics core to decline.